A bioinformatics researcher has Claude Code run very long shell commands in the background, some of them thousands of characters. She worries that each time one finishes or is stopped, the whole command text comes back to Claude and uses up room in the conversation.

Claude Code 2.1.321 addressed this. Background command notifications and TaskStop results now show Claude only the start and end of a command that is over 1,000 characters. The reason is that it saves context, the space that holds what Claude is working with. When her 3,000-character pipeline triggers a notification, or is stopped with TaskStop, Claude sees how the command begins and how it ends, without the middle. The shortening applies to commands over the 1,000-character mark.